While reviewing the database of the email-agent demo from the anthropics/claude-agent-sdk-demos repository, a backend engineer comes across an index on one column of the email table. He is tidying the schema and wonders whether that index earns its place.

The column is `imap_uid`, which the `add-imap-uid.sql` migration adds to the `emails` table in the SQLite database `database/emails.db`. It stores IMAP server UIDs, the identifiers of messages on the mail server, and these enable direct IMAP operations such as star, archive and mark as read without searching. The index on `imap_uid` is there to improve lookup performance for those IMAP operations, which is his reason to keep it. Emails stored before the migration have `NULL` in the column, and emails synced afterward have UIDs populated.